Which API should a new cross-session notes feature be built on? A developer writing a tabletop role-playing game master has this question, since the bot must remember non-player characters and unfinished quests from one game night to the next.

The memory tool on Claude Platform covers the remembering, and its API support has a single entry: the Messages API, marked Available for all models. No other API is listed for the tool. The build therefore targets `/v1/messages` with the `memory` tool in the request.

Claude requests file operations under `/memories`, and the game's server runs them and replies with a `tool_result` block. A failed operation is reported with `is_error` set to `true`:

```json
{
  "type": "tool_result",
  "tool_use_id": "toolu_01C4D5E6F7G8H9I0J1K2L3M4",
  "content": "Error: The path /memories/notes.txt does not exist",
  "is_error": true
}
```